# Incident review: an Agent Skill that repacked unchecked XML

This review covers a hypothetical Agent Skill, a `SKILL.md` instruction file that Claude follows to modify Word (.docx) documents.

**What happened.** A user asked for changes to an existing document and received a file with an XML error. The Skill's editing steps listed only two actions: change `word/document.xml`, then rebuild the file.

**Cause.** No check stood between editing and rebuilding. The Skill lacked a feedback loop, the pattern of running a validator, fixing errors and repeating.

**Scope.** The Skill handles new and existing documents on different paths. New content is built from scratch with the docx-js library and exported to .docx. Existing content is meant to be unpacked, modified directly in XML, validated after each change and repacked when complete. The missing piece was the validation on the second path.

**Fix.** The editing steps now read:

```markdown
1. Make your edits to `word/document.xml`
2. **Validate immediately**: `python ooxml/scripts/validate.py unpacked_dir/`
3. If validation fails:
   - Review the error message carefully
   - Fix the issues in the XML
   - Run validation again
4. **Only proceed when validation passes**
5. Rebuild: `python ooxml/scripts/pack.py unpacked_dir/ output.docx`
6. Test the output document
```

**Why the order matters.** Step 2 runs the check straight after the edit, which catches errors early. Step 3 tells Claude what a failure requires: study the message, repair the XML and rerun the script. Step 4 is the gate, so `pack.py` runs only on XML that has passed. Testing `output.docx` comes last.